Nadia runs operations at a small logistics firm and wants a bot that posts updates into her company's Zoom chat channels. She has never built anything on Zoom and wonders whether written instructions exist for getting an app registered and finding the keys it needs.

Anthropic's knowledge-work-plugins repository on GitHub contains a Zoom plugin under `partner-built/zoom-plugin`. It is a Claude plugin for planning, building and debugging Zoom integrations, and it includes a team-chat skill. Inside that skill, the file `skills/team-chat/concepts/environment-setup.md` is an Environment Setup guide. The guide describes itself as a complete walkthrough of configuring a Zoom Team Chat development environment, obtaining credentials and setting up the app. Nadia can follow it from the account prerequisites, through creating the app in the Zoom App Marketplace, to collecting each credential.